A market-research app has two modes. Quick lookups run Claude Fable 5.1 at its cheapest thinking setting, and full reports run at the deepest. The developer sees two oddities: quick lookups sometimes skip the search tool, and reports take ages or get cut off.

Both trace to effort, the control that trades intelligence against latency and cost. Claude Fable 5.1 has a specific behavior at each end of the range:

- At `low`, it calls search and retrieval tools less often, so it may answer from memory.
- At `xhigh` and `max`, it can think for longer before writing a long deliverable, which can take a long time or hit `max_tokens`.

For the quick mode, the developer should check whether searches are triggered when testing `low`. For the report mode, requests need room left for a long output. Testing each mode across levels, starting from the default `high`, shows which setting fits.